Running self-service actions and workflows from Claude, under governance and with built-in guardrails, is a capability that one Claude marketplace listing describes for its plugin. That plugin is Port IO, which ties Port's software catalog and context lake directly to Claude. The same emphasis appears in its tagline, which ends with the words "safely run actions."